**Q: I retried a `DELETE` on the Claude Tag API and got `404`. Did the first one fail? Separately, a credential ID I stored now gives `404`, and nobody deleted it.**

The first delete worked. In the Claude Tag API, a beta available to Claude Enterprise organizations, a repeated `DELETE` returns `404` because the resource is already gone. Repeating it is safe and leaves things as the first request left them.

Your second case has a different likely cause. A Bundle credential's ID (it starts with `apc_`) also returns `404` once a person replaces that credential's secret in claude.ai. A `404` on a credential therefore doesn't always mean a deletion. Ask whether an admin replaced the secret, and confirm that the Bundle in your request path is the one that holds the credential.